**I assume the VideoDB connector for Claude only works from the dialogue, so a silent clip would give it nothing to go on. Is that right?**

No. According to its Claude marketplace listing, the VideoDB connector analyzes scenes, actions and on-screen text shot by shot, and that includes videos without speech. A silent product demo or a wordless montage can still be broken down by what appears on screen. The listing also says that the answers and summaries you get are backed by playable clips showing the relevant moments, so you can watch the part of the video that an answer refers to.